Plugins customize Cowork, the way of using Claude in its desktop app. A plugin is a bundle of skills, which specify how to complete a task, and connectors to data on other platforms. Anthropic's corporate finance plugin is one example: it covers common workflows like journal entries, variance analyses, and reconciliation. Users can also build their own plugins to match how they like to work.